`/firetiger:create-agent` is the command in the Firetiger plugin for Claude Code that creates autonomous monitoring agents. The user states a goal in plain English, and the resulting agent provides always-on monitoring for any part of the system. Firetiger's marketplace listing gives two sample goals: "monitor API routes for errors and slow responses" and "watch for authentication failures."

```
/firetiger:create-agent
```